**Briefing: Claude agents on an Anthropic engineering team**

Anthropic's June 24, 2026 article on human-agent teams describes Claude agents dividing the day-to-day maintenance of a codebase. They triage feedback, plan, write code, review changes and report status. Every agent owns a clear task and works on its own schedule, and people set the goals and review the output.

**The kind of agent involved.** Anthropic calls AI models that work with many different humans simultaneously "multiplayer agents." Memory and skills of their own are something they have in common with regular agents. What sets them apart is that they carry their own credentials and live where work happens, which at Anthropic means collaboration tools like Slack.

**How the team is organized.** The article's second lesson gives each human and agent a defined role and the tools suited to it. Credentials, skills and tool access belong to each agent, while the roster, the artifacts and the working space are shared by the whole team. Roles vary by agent: data analysis, enforcement of the design standard and research synthesis are the article's examples. One engineering team at Anthropic began creating rosters to codify human and agent roles because doing so made driving its work much easier and more concrete.

**What broad access adds.** Anthropic reports that agents able to read meeting decisions won't suggest deprioritized tasks, and that agents with product specs from other teams can recommend patterns that worked there. Agents also routinely bring up relevant work that humans would have missed, since they read large volumes of text far faster than people do.